**`python-pptx` limits noted by the pptx skill**

`python-pptx` will not do three things, according to the pptx skill in Anthropic's `anthropics/skills` repository. It cannot duplicate a slide, since its only entry point is `add_slide(layout)`. It does not preserve formatting through `text_frame.text = "..."`, which collapses the paragraph to a single unstyled run; assign `run.text` instead. It also cannot read the SVG or EMF formats that most template art uses, and `add_picture` raises `UnidentifiedImageError` on them.